`k12-lesson-differentiation` is an agent skill published in Anthropic's GitHub repository anthropics/k12-teacher-skills. It is one of four skills in that repository, all of which are included with Claude for Teachers. The skill takes a K-12 lesson that already exists and adapts it for students at three proficiency levels: below grade level, at grade level and above grade level. It covers four subjects, namely math, ELA, science and social studies.